**Cloud recording in a Zoom Video SDK web session**

Starting a cloud recording in the Zoom Video SDK for Web is labelled a host action and is done with `startCloudRecording()`. The recording can then be paused with `pauseCloudRecording()`, continued with `resumeCloudRecording()` and ended with `stopCloudRecording()`. An app follows the state through `recording-change` and through `individual-recording-change`, where `userId` is optional. All four methods are on the `RecordingClient` feature client, as described in the Zoom plugin's web reference in anthropics/knowledge-work-plugins.

```typescript
const client = ZoomVideo.createClient();
client.on('recording-change', ({ state }) => { /* state: RecordingStatus */ });
client.on('individual-recording-change', ({ state, userId }) => { /* userId is optional */ });
```